**Sign-in events showing up for an organization-restricted key**

Sign-ins, sign-outs and edits to a parent organization's security settings started appearing in Activity Feed results for Compliance API keys limited to a single organization on December 8, 2026. Not every parent organization received the change at once, and parent-level keys saw no difference. An export loop that quits on a page shorter than `limit` can miss activities, because short pages are possible before the end. The reliable stopping signal is `has_more` equal to `false`.